**Q: My skill files sit behind presigned URLs, and `curl` downloads them fine. That rules out CORS as the reason a skill won't load in the Claude Office add-in, right?**

It doesn't rule it out. `curl` ignores CORS, so a successful download says nothing about what the add-in's browser will accept. A presigned URL authenticates the request, but it doesn't grant CORS. For `skills[].url`, CORS has to be configured on the storage bucket, not on the URL.

The claude-for-msft-365-install bootstrap guide says this case bites hardest: `curl` works, the signature is valid and the object exists, yet the skill still doesn't load. S3 needs a bucket CORS config, GCS needs `gsutil cors set`, and Azure needs blob service CORS rules.